Elif, a student building a library catalog assistant, plans to have her search function return a finished web page so that readers see an interactive book list in chat. A classmate tells her that the data and the page should travel separately.

The classmate is right, according to Anthropic's `build-mcp-app` skill. In an MCP app, an MCP server that serves interactive widgets, a widget-enabled tool has two separate registrations. The tool declares its UI through `_meta.ui.resourceUri`, and its handler returns plain text or JSON, not the HTML. A separately registered resource serves the HTML.

When Claude calls the tool, the host sees `_meta.ui.resourceUri`, fetches that resource, renders it in an iframe, and pipes the tool's return value into the iframe through the `ontoolresult` event. The skill's contact picker receives its data this way:

```javascript
app.ontoolresult = ({ content }) => {
  const contacts = JSON.parse(content[0].text);
  render(contacts);
};
```